**The two Sentry authorizations in the Sentry triage quickstart**

The Sentry triage quickstart, found at `managed-agents/sentry` in Anthropic's claude-quickstarts repository, uses two separate Sentry authorizations on purpose. The first is the MCP OAuth of the Sentry plugin for Claude Code. Claude Code owns that credential and does not expose it; the user signs in with `/mcp`, and setup uses it to list orgs and projects. The second is an `mcp_oauth` credential stored in a Claude Managed Agents vault. It belongs to the scheduled agent that triages issues, and Anthropic refreshes it.